`created_at[gte]` and `created_at[lte]` are the optional time filters of List Memory Versions, the beta Amazon Bedrock endpoint that lists the history of a Claude Managed Agents memory store. Both take a date-time string. `created_at[gte]` keeps versions created at or after the given time, and `created_at[lte]` keeps versions created at or before it. Each bound is inclusive, so a version written exactly at the boundary time is returned.

```http
GET /anthropic/v1/memory_stores/{memory_store_id}/memory_versions?created_at[gte]=2026-03-15T10:00:00Z
```